**What a shipping-quote agent can do once one carrier replies**

A furniture exporter's agent on Claude Managed Agents gathers freight quotes from several slow carriers at once. The developer, sketching its behavior, asks whether the agent sits idle until every quote is in.

It doesn't have to. In a session with async tools (beta, select models), the agent calls tools through short scripts that Anthropic's servers run. While they run, the agent waits until one of three things happens:

- a script gives output,
- a script ends, or
- a message arrives.

After any of these, the agent has three choices: respond, start more scripts, or wait again. When the first carrier's script gives output, the agent might report that price, launch a script to estimate customs fees, or keep waiting for the others. A buyer's message that arrives midway likewise ends the wait, so the agent can answer it.